When a company on a Claude Team or Enterprise plan wants a copy of its conversation data along with its user data, the tool for that job is the organization data export. Only one role can start it: the Primary Owner. An Owner or member who needs that full copy has to ask the Primary Owner, because the feature is restricted to that role on those two plans.